**I already set each tenant's own `ANTHROPIC_API_KEY` in `env` and reject blank keys. A valid tenant key always wins in the Claude Agent SDK, doesn't it?**

Not always, so three more precautions apply when tenants supply their own keys, in either TypeScript or Python. First, keep your own credentials out of the container, and that includes saved logins and credentials in managed settings. Second, keep provider variables such as `CLAUDE_CODE_USE_BEDROCK` out as well, because they override even a valid tenant key. Third, if a proxy adds your key to outgoing requests, switch that injection off for tenant sessions. Each step guards against a tenant's Claude Agent SDK session running on your credentials.